**The prompt already lives in my head and the agent exists, so surely an agent ID plus a cron string is a complete request for a recurring Claude job?**

That covers two of four required pieces. Creating a scheduled deployment in Claude Managed Agents (beta) takes agent configuration, environment configuration, at least one initial event and a `schedule`. The initial event starts each session's work and is either a `user.message` or a `user.define_outcome`. In the Python SDK, the four pieces are the arguments `agent`, `environment_id`, `initial_events` and `schedule`, passed here next to a `name`:

```python
deployment = client.beta.deployments.create(
    name="Weekly compliance scan",
    agent=agent.id,
    environment_id=environment.id,
    initial_events=[
        {
            "type": "user.message",
            "content": [{"type": "text", "text": "Run the weekly compliance scan."}],
        },
    ],
    schedule={
        "type": "cron",
        "expression": "0 20 * * 5",
        "timezone": "America/New_York",
    },
)
```